An invoice-processing service resubmits every failed item from its nightly bulk Claude job. Some succeed the second time, while a stubborn handful fail again each night. The retry code treats all failures alike.

Claude's Message Batches API, which processes Messages API requests asynchronously, reports enough to separate them. For a result of type `"errored"`, the API error is nested at `result.result.error.error`, with `error` appearing twice. In Python:

```python
for result in client.messages.batches.results(message_batch.id):
    if result.result.type == "errored":
        api_error = result.result.error.error
        if api_error.type == "invalid_request_error":
            print(f"[{result.custom_id}] Validation error - fix request and retry")
        else:
            print(f"[{result.custom_id}] Server error - safe to retry")
```

An `"invalid_request_error"` is a validation error, so the request has to be fixed before another attempt. Any other type is a server error that is safe to retry. The service should automatically resend only the second group.